Three tools are listed for searching and booking Accor hotels with Claude. One is named `get_hotel_offers`, another is `search_hotel_by_name`, and the remaining one is `search_best_hotel_rates`. Together they make up the full "Tools" list shown on the Claude marketplace page of the plugin that supplies them, ALL Accor, found at claude.com/marketplace/plugins/all-accor.